How long should a check of legal sources count as good? A law librarian named Tomás asks himself this while finishing two community skills for the legal-builder-hub plugin in Anthropic's claude-for-legal repository. One bundles agency rules, and the other bundles a firm's formatting templates.

The `freshness_window` field in `SKILL.md` frontmatter states how long an author's verification of the bundled references remains good. Its default depends on the content: 6 months for regulatory or statutory material, and 12 months for procedural or stylistic material. Tomás therefore uses `6 months` for the agency rules and `12 months` for the templates.

The companion field `verified_against` lists the URLs where he did the verifying, so that a user can open those sources and check them personally:

```yaml
freshness_window: 6 months
verified_against:
  - https://www.ecfr.gov/current/title-16/part-312
```